**Worked example: following three credentials through the MCP Inspector**

Dana uses the MCP Inspector v2 with three servers: a stdio server with an API token in its `env:` values, a remote server that uses OAuth, and a remote server with a static `Authorization` value in `headers`. She wants to commit `mcp.json` for her team.

**Which values are in the file?** The Inspector keeps credentials out of `mcp.json`, `client.json` and `oauth.json` so that those files can be shared, committed or synced. The `env:` token is stored as a secret. So are the OAuth server's client secret and its acquired access, refresh and ID tokens, the tokens being subject to `MCP_INSPECTOR_PERSIST_TOKENS`. The same treatment would apply to dynamically registered client secrets and their registration access tokens and, under enterprise-managed authorization, to identity provider (IdP) session tokens and the enterprise IdP client secret. The `Authorization` header is different: `headers` are not secrets and are saved exactly as written, so committing `mcp.json` would publish that value.

**Where do the secrets live in Docker?** Dana runs the container with no volume on `/home/node/.mcp-inspector`. A container has no OS keychain, so the secrets stay in memory for the session and are gone once the container exits.

**What about a host with no keychain?** There they land in `secrets.json`. Dana set no key, so the file is plaintext with mode `0600`. That blocks other non-root users while the mode holds. It does not block root, `docker` group members on a container host, anyone with a copy (backup, snapshot, synced home directory, commit), or any program running as Dana, including the stdio server that the Inspector starts for her.